An online bookshop has modest monitoring needs. It answers shopper questions through the Messages API, regenerates catalog blurbs through the Message Batches API, and makes Sessions API requests for a returns agent. The owner wants a record of those requests and the tokens they consume, and the developer is stuck deciding which kind of instrumentation would cover them.

For this list, either kind of OpenTelemetry tracing on Claude Platform works. SDK tracing, set up in code, and API tracing, set up in the Claude Console or with the Admin API, both capture Messages API requests, Message Batches API requests, Sessions API requests, and token usage. The choice therefore turns on other things: SDK tracing needs no permission but covers only clients using the Anthropic SDK, while API tracing needs the Admin permission and covers any client.